**Q: The MCP server I want has a README covering only Cursor and Claude Desktop. No mention of Claude Code at all, so I guess it's incompatible?**

A missing `claude mcp add` command doesn't rule it out, because MCP (Model Context Protocol) servers aren't specific to Claude Code. Search the instructions for one of three things:

- **A URL**, such as `https://mcp.example.com/mcp`, means the server is remote.
- **A launch command**, such as `npx -y <MCP_SERVER_PACKAGE>`, means it runs on your machine.
- **An `mcpServers` JSON block** is configuration for another client's settings file.

Each is an input that Claude Code accepts. An `https://` URL goes with `--transport http`, a launch command goes after `--`, and the object inside `mcpServers` goes to `claude mcp add-json`.